**A migration check before moving tool calls to the 5.1 models**

Searching a codebase before a model switch can prevent a run of 400 errors. When the target is Claude Fable 5.1 or Claude Mythos 5.1, both launched on September 1, 2026, the parameter to search for is `tool_choice`. Calls that set its type to `auto` or `none` can stay as written. Calls that set it to `tool` or `any` are rejected, because neither model supports those types. If such a call existed to ensure schema-conformant tool inputs, structured outputs or strict tool use provides that guarantee.